`reference_id` is an optional field of `external_user_details` on a Claude API user profile (beta, created with `POST /v1/user_profiles`). It carries the platform's own reference for the entity, for example the key of the end-user's row in the platform's database, in 1 to 255 characters. Anthropic does not interpret the value. Uniqueness is not enforced either, so the API does not guarantee that a given `reference_id` appears on only one profile.

```json
{ "external_user_details": { "reference_id": "user_48213" } }
```